**Q: I archived a couple of tunnels a while back, and now they don't show up when I list tunnels through Terraform. How do I get them to appear?**

Set `include_archived` to true. In the Anthropic Terraform provider (`anthropics/anthropic`, in public beta), the `anthropic_beta_tunnels` data source has an optional Boolean argument, `include_archived`, that decides whether archived tunnels are part of the results. Its default is false, which is why your archived tunnels are missing from the `items` list.

```hcl
data "anthropic_beta_tunnels" "with_archived" {
  include_archived = true
}
```

With that setting, archived tunnels are included. You can tell them apart by the `archived_at` attribute on each item, which is null for a tunnel that is not archived.